Users of a remote-interview tool drag their browser windows between a laptop screen and a large monitor. The developer wants the requested Zoom video quality to follow the space available.

The HD video resolution guide in the partner-built Zoom plugin for Claude (anthropics/knowledge-work-plugins repository) listens for `resize`, measures the container with `getBoundingClientRect()`, and calls `stream.attachVideo` with a matching quality:

```javascript
window.addEventListener('resize', () => {
  const container = document.getElementById('zoom-container');
  const rect = container.getBoundingClientRect();

  if (rect.width >= 1920 && rect.height >= 1080) {
    stream.attachVideo(userId, VideoQuality.Video_1080P);
  } else if (rect.width >= 1280 && rect.height >= 720) {
    stream.attachVideo(userId, VideoQuality.Video_720P);
  } else {
    stream.attachVideo(userId, VideoQuality.Video_360P);
  }
});
```

A container of at least 1920×1080 gets 1080p, one of at least 1280×720 gets 720p, and anything smaller gets 360p. Width and height must both meet the threshold.